**Which IAM action lists skill versions on Claude Platform on AWS?**

*I gave my role `ListSkills`, expecting it to cover listing a skill's versions as well. Is that right?*

Listing versions falls under `GetSkill`, not `ListSkills`. On Claude Platform on AWS, `aws-external-anthropic:ListSkills` authorizes only `GET /v1/skills`. Reads beneath a specific skill need `aws-external-anthropic:GetSkill`, which covers four routes:

- `GET /v1/skills/{id}`
- `GET /v1/skills/{id}/versions`
- `GET /v1/skills/{id}/versions/{version}`
- `GET /v1/skills/{id}/versions/{version}/content`

So `GetSkill` lets a principal read the skill, list its versions, read one version and download that version's content. On the write side, creating a skill with `POST /v1/skills` requires `CreateSkill`, and removing one with `DELETE /v1/skills/{id}` requires `DeleteSkill`.